**Finding out how a Python stream from Claude ended**

Suppose a Python application streams output from `claude-opus-5-6` and needs to know whether the text was cut off at the token limit. With the Anthropic Python SDK, it iterates over the stream's events, picks out those of type `"message_delta"`, and checks that the stop reason has a value before using it. The attribute to read is `event.delta.stop_reason`.

```python
client = anthropic.Anthropic()

with client.messages.stream(
    model="claude-opus-5-6",
    max_tokens=1024,
    messages=[{"role": "user", "content": "Explain how tides work."}],
) as stream:
    for event in stream:
        if event.type == "message_delta":
            reason = event.delta.stop_reason
            if reason:
                print("Truncated" if reason == "max_tokens" else reason)
```